The developer of a travel-booking agent sent `thinking: {"type": "between_tools"}` to Claude Sonnet 5.5 to skip up-front thinking, and was surprised to still receive `thinking` blocks. Each held a short summary, so he planned to strip them from the history before the next request.

He should keep them. Between tool calls, Claude Sonnet 5.5 writes notes on what it found and what comes next. With `between_tools`, a note longer than a sentence or two arrives as a `thinking` block, and the block's visible text is a summary of that note.

The summary is only what the developer sees. When the block is returned to the Claude API, the model gets back the complete note it wrote. His agent loop should therefore resend every `thinking` block exactly as received, together with the rest of the assistant turn, without editing or removing it.